**Claude stopping early despite an instruction-style hook**

Someone who wants Claude Code to keep working under a certain condition may write a hook whose text reads like an order, such as "Carry on if the build is broken". On October 8, 2026, version 2.1.294 improved the way such text is judged, which made early stops less likely. The hooks covered were those of type `prompt`, written as instructions, on two events: Stop and SubagentStop.